**Quick rule of thumb: when is a subagent worth it in Claude Code?**

A subagent is a specialized assistant with its own context window and its own tool access, and it beats the main conversation in three cases.

First, the task generates verbose output that you don't need in your main context, such as a test run or a log file being processed. Second, you want to limit which tools are available for the task. Third, the work is self-contained and its outcome can come back as a summary. Tasks that need frequent back-and-forth or a quick, targeted change fit the main conversation better.